A chart or a screenshot produced by a tool on a Model Context Protocol server can be retrieved as an image through Claude's Messages API. An application that depends on several such servers can likewise attach them all to one request. Images from tools and multiple servers per request are both key features of the MCP connector, which Claude Platform offers in beta.